"Allow members to export their own data" is a setting for Claude organizations, located in the "Data management" section. Both Owners and Primary Owners can turn it on. With the setting enabled, users in the organization can export their own chats, and no export of the whole organization is needed for them to do so.